**Q: I blocked ClaudeBot on my main domain. That takes care of my blog and shop subdomains too, right?**

Don't count on it. Anthropic asks you to add the rule for every subdomain you wish to opt out, so the blog and the shop each need it as well.

To block an Anthropic bot from an entire website, put a rule like this in the robots.txt file in the top-level directory:

```
User-agent: ClaudeBot
Disallow: /
```

The `User-agent` line names the bot being blocked, and `Disallow: /` covers the whole site. ClaudeBot is the example here. Anthropic's other two robots are Claude-User and Claude-SearchBot, so decide separately whether you also want to block those.